# Rollout briefing: checks for a Claude Office add-in bootstrap deployment

A bootstrap endpoint gives the Claude Office add-in per-user `mcp_servers` and `skills`. Several misconfigurations are hard to see from the add-in. These checks follow the bootstrap guide in Anthropic's claude-for-msft-365-install plugin.

**Bootstrap handler.** The recommended CORS preflight for `bootstrap_url` returns `Access-Control-Allow-Origin: https://pivot.claude.ai`, `Access-Control-Allow-Methods: GET` and `Access-Control-Allow-Headers: Authorization, X-Claude-User-Agent, *`. The guide considers the header wildcard safe because the Entra token provides the security, but the origin should stay pinned. Handlers behind API Gateway or Cloud Functions also need the `OPTIONS` preflight configured.

**MCP servers.** Each `mcp_servers[].url` depends on CORS set on that server. Linear, Atlassian and similar public servers already allow the add-in; an internal server almost certainly needs the rule added.

**Connector templates.** Every `{{key}}` in an entry's `url` or `headers` must have a value. A typo or a key never set makes the add-in drop that connector with no error shown, so templates are the first suspect when one goes missing.

**Telemetry.** Most OTEL collectors default to same-origin only. For `otlp_endpoint`, set `cors.allowed_origins` on the OTLP/HTTP receiver.

**Skill storage.** CORS for `skills[].url` belongs on the bucket, since a presigned URL authenticates without granting CORS. A passing `curl` test does not settle the question, because `curl` ignores CORS; the signature can be valid and the object present while the skill still fails to load. Apply a one-time rule allowing GET from `https://pivot.claude.ai`, held in `cors.json` for S3 and GCS:

```bash
# S3
aws s3api put-bucket-cors --bucket <name> --cors-configuration file://cors.json
# GCS
gsutil cors set cors.json gs://<bucket>
# Azure
az storage cors add --services b --methods GET --origins https://pivot.claude.ai --allowed-headers '*' --account-name <name>
```